**Q: How do I automatically check in Python that the JSON Claude generated for my eval is real JSON?**

Try to load it and treat a decoding error as failure. The Claude Academy course "Claude with Google Cloud's Vertex AI" uses this function in its code grader, the part of a prompt evaluation that checks syntax with code:

```python
import json

def validate_json(text):
    try:
        json.loads(text.strip())
        return 10
    except json.JSONDecodeError:
        return 0
```

The call to `text.strip()` removes leading and trailing whitespace, and `json.loads` attempts the parse. Valid JSON earns a score of 10, while a `json.JSONDecodeError` produces 0. Whether the JSON actually answers the task is scored separately by the model grader.